Requests for quotation (RFQs) reach a manufacturer in many forms: forwarded email threads, phone photos of marked-up prints, portal exports, spreadsheets and PDF drawing packages. Getting the specifications, quantities and dates out of them and into a single consistent form, with every field pointing back to its originating file and page, is the job of one skill in the Claude for Manufacturing plugin. That skill is called customer-inquiry-intake, and it accepts the RFQ however the customer sent it.